**Q: Headers for fetching Message Batch results in the Claude API? Which ones does the endpoint define?**

Two, and both are optional strings: `anthropic-version` and `anthropic-workspace-id`. They apply to the Retrieve Message Batch results endpoint, `GET /v1/messages/batches/{message_batch_id}/results`. A call to `api.anthropic.com` can send the version header alongside your credentials:

```bash
curl https://api.anthropic.com/v1/messages/batches/$MESSAGE_BATCH_ID/results \
    -H 'anthropic-version: 2026-10-21' \
    -H "Authorization: Bearer $ANTHROPIC_API_KEY"
```

The workspace header shows up in a call to Claude Platform on AWS, which passes both:

```bash
curl https://aws-external-anthropic.$AWS_REGION.api.aws/v1/messages/batches/$MESSAGE_BATCH_ID/results \
    -H 'anthropic-version: 2026-10-21' \
    --aws-sigv4 "aws:amz:$AWS_REGION:aws-external-anthropic" \
    --user "$AWS_ACCESS_KEY_ID:$AWS_SECRET_ACCESS_KEY" \
    -H "x-amz-security-token: $AWS_SESSION_TOKEN" \
    -H "anthropic-workspace-id: $ANTHROPIC_AWS_WORKSPACE_ID"
```